**Q: Where's the person's identity on a Claude Enterprise cost row? I expected a top-level `user_id`.**

It sits under `group.actor`. When you group the Usage and Cost Analytics API cost endpoint by actor, each member's row contains `group.actor.user_id` and `group.actor.email_address`. In the Python SDK, read them after confirming that the actor isn't `None` and has the type `"user_actor"`:

```python
client = anthropic.Anthropic()

cost_rows = client.beta.organization.analytics.cost.list(
    starting_at="2026-06-01T00:00:00Z",
    actor_types=["user_actor"],
    group_by=["actor"],
    limit=1000,
)

for cost_row in cost_rows:
    actor = cost_row.group.actor
    if actor is not None and actor.type == "user_actor":
        print(f"{actor.user_id} {actor.email_address}: {cost_row.cost.amount}")
```

`cost.amount` is that member's spend in minor units of the row's `cost.currency`, such as cents. The call needs an Admin API key with the `read:analytics` scope.